**I'm about to schedule a daily digest with Claude Tag. How do I keep it consistent so people can skim it?**

Spell out the format in the prompt itself. When the Slack message that schedules the digest names its sections, every digest comes back in the same readable shape. This prompt names three:

```text
@Claude every weekday at 5pm, post a project digest: what moved today, what's blocked, and what hasn't been touched in three days.
```

The sections here are what moved, what's blocked, and what has gone untouched. Those three are an example, and the point is that you state the structure when you set up the recurring digest in the project channel.